If old thinking blocks vanish from the input after being passed back to an Opus or Sonnet model on the Claude API under default settings, the model predates its family's cutoff. If the blocks remain and count toward the context window, the model is at or past the cutoff. Those cutoffs are Claude Opus 4.5 for the Opus family and Claude Sonnet 4.6 for the Sonnet family.